**What do I get back when I retrieve an organization webhook endpoint?**

In the Claude API, the beta Get Organization Webhook Endpoint operation (`GET /v1/organizations/webhooks/{webhook_endpoint_id}`, sent with `anthropic-beta: webhooks-2026-10-07`) returns a `BetaOrganizationWebhookEndpoint` object. That object describes a webhook endpoint owned by the organization instead of a workspace. The example 200 response has nine fields: `id`, `created_at`, `description`, `disabled_reason`, `enabled_events`, `name`, `state`, `updated_at` and `url`.

```json
{
  "id": "id",
  "created_at": "2019-12-27T18:11:19.117Z",
  "description": "description",
  "disabled_reason": "disabled_reason",
  "enabled_events": [
    "external_key.failed"
  ],
  "name": "name",
  "state": "disabled",
  "updated_at": "2019-12-27T18:11:19.117Z",
  "url": "url"
}
```

Several of those values, such as `"id"` and `"url"`, are placeholders.